A factory-monitoring team runs a small k3s cluster and has installed self-hosted Claude Managed Agents on it to analyze sensor logs. Web requests from agent commands fail as intended, yet an engineer notices that `ping` still gets replies from inside the pods.

The cause is the network plugin. Certain Kubernetes plugins, kube-router in k3s among them, let pings pass around network policies. Code in a sandbox, the pod that runs an agent's shell and file tools, can then place data inside a ping and send it to any address.

Changing `egress.mode` in `cma-values.yaml` won't solve it: the gap exists in `closed`, `gateway` and `publicInternet` alike. The remedy is to ping one sandbox pod from another, and if a reply arrives, add `iptables` and `ip6tables` rules that drop echo requests on each sandbox node. A retest should report `100% packet loss`.